A tenant using a property-management app sends one message covering a leaking ceiling, a lost mailbox key and a question about next month's rent. The developer's router, built on the Claude API with `claude-haiku-5-5`, must pick one queue, and its prompt says nothing about which problem matters most.

Tickets with multiple issues in a single interaction are an expected edge case, because the model might have difficulty identifying the primary concern. The solution is to clarify the prioritization of intents (the ticket categories), so that Claude can better rank the intents it extracts and identify the primary one. The developer chooses an order that suits the business and adds it to the classification prompt, for example:

```
If a ticket raises several issues, rank them in this order: repairs, building access, billing. Return the highest-ranked intent.
```

Under that order, the leak is the primary concern.